**The Readiness page in Claude for Government**

The Readiness page is part of the organization admin portal in Claude for Government. It shows what an organization still needs before its members can use Claude, and it points to where each outstanding item is resolved. Its checks cover credits, spend caps, seats, seat tiers, models and products. The page is written for organization owners in two situations: setting up an organization for the first time, and working out why the organization's users are unable to use Claude.